**Where am I supposed to run the `spire-agent` test fetch: my laptop, the node, or the pod?**

Run it wherever the process matches the SPIRE registration entry, because the Workload API attests its caller. For a Kubernetes entry, use a pod that satisfies the entry's selectors and has the agent socket mounted. `kubectl exec` is one way in. Inside the pod, request a JWT-SVID for the Claude API audience:

```bash
spire-agent api fetch jwt \
  -audience https://api.anthropic.com \
  -socketPath /run/spire/sockets/agent.sock
```

On VMs and bare-metal hosts, run the same command as the user or process that the entry's `unix:` selectors match. An unattested host shell gets `no identity issued`.